Volunteers who maintain an open-source calendar library have stopped reading their bot's comments, since too many flagged problems turned out to be nothing. They want quick feedback when a contributor submits a patch and a deeper look before each release.

Claude Opus 5 reviews code with high precision and recall. It finds real bugs at a high rate per pass, and the additional findings it raises are mostly real issues, not false positives.

Both schedules can use the same model. Effort is the parameter that controls how much the model thinks, and the review accuracy of Claude Opus 5 holds at lower effort settings. The maintainers can therefore run a fast pass at lower effort when a patch arrives for review, then follow with a more thorough pass later, ahead of the release.